The general counsel of a software firm is wrapping up a dismissed employment claim and worries that a wrong date or dollar amount could land in the records before anyone looks at it. The matter-close skill in the litigation-legal plugin of Anthropic's claude-for-legal repository includes a confirmation step for this. Claude is told to show the user the full close entry and the YAML changes before writing them.

The close entry is the final record appended to the matter's `history.md`. The YAML changes update the matter's row in `_log.yaml`, the matter log:

```yaml
status: closed
closed: [YYYY-MM-DD]
outcome: [resolution-type]
final_cost: [dollar amount]
last_updated: [today]   # close is the last touch; record it
```

He sees both in full first, so he can check the resolution type, date and cost before they are written.